# Decision guide: what does your provider need for the 5.6 models in Claude Code?

Claude Code 2.1.354 (December 21, 2026) rolled out Claude Opus 5.6 and Sonnet 5.6 differently on each provider. Find yours below.

| Provider | What the release did | What to do |
|---|---|---|
| Google Cloud's Agent Platform | Moved Opus and Sonnet to 5.6, in the region set for 5.5; kept 5.5 if that region lacked them | Set `VERTEX_REGION_CLAUDE_5_6_OPUS` or `VERTEX_REGION_CLAUDE_5_6_SONNET` to choose another region |
| Amazon Bedrock, most regions | Moved Opus and Sonnet to 5.6 | Check quota |
| Amazon Bedrock in the EU, Japan, Australia | Kept an older Opus and Sonnet while no 5.6 profile existed | `ANTHROPIC_BEDROCK_REGION_PREFIX=global` sends all models to global profiles |
| Microsoft Foundry | Made Sonnet 5.6 the default model | Deploy `claude-sonnet-5-6`, or point `ANTHROPIC_DEFAULT_SONNET_MODEL` at a deployed model |
| Claude apps gateway | Stayed on 5.5; `auto_include_builtin_models` left out both new models | An admin lists them under `models`; until then they are refused |

**No quota?** On Agent Platform and in the Bedrock regions that moved, requests failed or hung. The remedy was to set `ANTHROPIC_DEFAULT_OPUS_MODEL` and `ANTHROPIC_DEFAULT_SONNET_MODEL`. Claude Platform on AWS, Claude Models on Google Cloud (Anthropic managed) and Amazon Bedrock (Mantle) instead dropped to an older Opus or Sonnet when an account lacked the new model. Mantle (`bedrock-mantle`) offered neither 5.6 model at release.

**Naming a full ID on Bedrock?** `claude-opus-5-6` can go to the `global.` profile if your region has none. A `modelOverrides` mapping to a regional profile keeps it in your region.

**Restricting models?** `enforceAvailableModels` began keeping the previous default when the list permits it but not the new default, where it formerly used the first entry.